**Get a plugin: `GET /v1/organizations/plugins/{plugin_id}`**

`GET /v1/organizations/plugins/{plugin_id}` is the endpoint of the Claude Enterprise Plugins API that returns one plugin, identified by the ID in the path. It requires an Enterprise Admin API key with the `read:plugins` scope. The API is available to Claude Enterprise organizations only, not to Claude Platform (Claude Console) organizations or organizations with HIPAA readiness enabled. The Python SDK method is `client.organization.plugins.retrieve`:

```python
import anthropic

client = anthropic.Anthropic()

plugin = client.organization.plugins.retrieve("plugin_01Hq3vX8kZcN2mB7pR4tY9wL")

print(f"id: {plugin.id}")
print(f"name: {plugin.name}")
```